**Since connector settings in Claude Enterprise are reversible, I can just pull write access quietly if I change my mind, right?**

You can change the setting, but doing it quietly is a mistake. The two directions affect members differently. Widening access, such as adding a connector to a group or moving it from read-only to read-write, costs members nothing. Narrowing needs care, because revoking write access or removing a connector breaks the workflows members built on it. A team that relies on Claude to file tickets in its tracker would lose that workflow when write access is revoked.

Best practice is to announce any connector access change, in either direction, so members are aware of it.